A command-line tool written for a university IT team downloads the instructions staff have saved for Claude. Some runs finish early and miss people. The loop stops as soon as a batch comes back shorter than requested, a shortcut the author has used with other services.

With the Compliance API's user preferences endpoint, `GET /v1/compliance/organizations/{org_uuid}/user_preferences`, batch size says nothing about the end of the list. A page may contain fewer results than `limit`, or even none, and more pages can still follow.

The reliable stop signal is `next_page` being `null`, which happens exactly when `has_more` is `false`. Until then, the tool should send `next_page` back unchanged as the `page` query parameter and request again, including after an empty `data` array. The endpoint is in beta and limited to Claude Enterprise organizations.